A developer at a gym chain is building an MCP server that shows members their own class bookings through Claude. She wonders what will arrive in each request that tells her code whether Ahmed or Lucy is asking.

With OAuth, that signal is the access token, a temporary secret that identifies one person. Claude gets the token after the person signs in through the identity provider, the service that manages the gym's member accounts. From then on, Claude sends the token with every request to the MCP server.

Claude doesn't check the token. Her code has to confirm that the identity provider issued it for this MCP server, refuse any request that fails, and decide what that member may see. The token is only for her server and must never be passed on to another API.